**Our AI tool is only used internally, on staff. Can we treat it as out of scope for an impact assessment?**

The `aia-generation` skill in Anthropic's claude-for-legal ai-governance-legal plugin cautions against that assumption: "don't assume internal-only systems are out of scope." Its reasoning is that most regimes treat employee data as personal data and treat employee monitoring as consequential. The skill also notes that many regimes draw their distinctions by risk tier, by the affected population and by how consequential the decision is, and it tells Claude to research the specific criteria for each regime in the company's regulatory footprint.